**Q: If I reuse the same `session_id` later in the Kubernetes tier of the Claude Agent SDK hosting cookbook, the agent will always remember the conversation, correct?**

Not always. While the session's pod is alive, within the idle-timeout window, follow-up messages resume the conversation exactly as in Tier 1 (local Docker) and Tier 2 (Modal). Once the pod is reaped, its `/data` directory, where transcripts are written, is gone. The next message on that `session_id` gets a fresh pod with no history. The cookbook calls this fine for a demo, saying that "sessions outlive the curl, not the cluster." For production, it says you need durable storage that survives pod recycle.